**Some repos in my Claude Tag Bundle should be editable by Claude and others only readable. Is that a permission flag on each entry?**

There's no per-entry flag. In the Claude Tag API (beta, Claude Enterprise organizations only), a Bundle holds two separate repository lists, and the list an entry sits in decides its access. Entries that get write access go in `repositories`. Entries that get read-only access go in `read_only_repositories`.

The spelling shifts with the SDK language. C# and Go use `Repositories` for the write access list. For the read-only list, Java and PHP use `readOnlyRepositories`, while C# and Go use `ReadOnlyRepositories`. A JSON body with one entry in each list looks like this:

```json
{
  "repositories": ["acme/api"],
  "read_only_repositories": ["acme/handbook"]
}
```